**Q: A redesigned Claude project uses up my limits at about the pace of one Claude Code session, doesn't it?**

Not necessarily, and Anthropic warns that projects can reach usage limits faster. A redesigned Claude project, in beta in Claude Code as of September 17, 2026, can run several threads at once, and each thread is a full Claude Code session. You can check project-specific usage to see what a given project consumes. You can also select the model and effort levels used by the coordinator chat, which directs the work, as well as by the worker threads that carry it out.